**Self-test: picking the right value on Claude Platform**

Try each question before reading its answer.

**1. A script adds a member to a Claude Enterprise organization and asks for the `developer` role. Will the API assign it?**
No. `developer` is a Claude Console organization role, and Claude Enterprise organizations have a different set. Through the API, only `user` and `managed` can be assigned there.

**2. Which of these are workspace roles: `admin`, `workspace_admin`, `billing`, `workspace_billing`?**
`workspace_admin` and `workspace_billing`. The other two workspace roles are `workspace_user` and `workspace_developer`. The unprefixed names are organization roles in Claude Console organizations.

**3. A customer pays you for API access that you resell. What `access_type` goes on its user profile?**
`"passthrough"`. A user profile is the record, created with `POST /v1/user_profiles`, that lets requests be attributed to an end customer. In the Python SDK:

```python
profile = client.user_profiles.create(
    name="Northwind Labs",
    access_type="passthrough",
    external_user_details={"reference_id": "acct-881"},
)
```

**4. Another customer subscribes to your Claude-powered support product. What `access_type` now?**
Leave it out. The default, `application`, is meant for a customer that uses your product.

**5. The Python client in question 3 picks up an Admin API key (`sk-ant-admin...`). Is that the correct credential?**
It is not. On the Claude API, the user profile endpoints need a Developer API key or a token scoped `workspace:developer`.

**6. Can a service account register profiles?**
Yes, provided it has the developer role or higher. The same requirement holds for a person.